**Does MCP tunnel setup run only once on Argo CD?**

*I thought setup for the Claude Enterprise MCP tunnel stack was a first-install thing. Does it really come back whenever Argo CD syncs?*

It does, with two exceptions. Every full Argo CD sync runs the tunnel stack's setup component unless the chart value `setup.skip` is `true` or you use your own server certificate.

The setup component stores the certificates in a Kubernetes Secret that has the same name as the Argo CD Application. For an Application named `mcp-tunnel-3`, for example, the Secret is `mcp-tunnel-3`. What a repeat run means for you depends on who creates the certificates: a setup token or your own certificate authority.